A Go program can stream a tool conversation with Claude one step at a time, as an alternative to ranging over `AllStreaming()`. With the Anthropic Go SDK, an outer loop keeps going while the runner is not yet completed, and an inner loop reads the streaming events of the current step.

```go
// runner is a BetaToolRunnerStreaming from NewToolRunnerStreaming()
for !runner.IsCompleted() {
	for event, err := range runner.NextStreaming(ctx) {
		// Handle each event and err...
	}
}
```

The completion check is `IsCompleted()`, and the method that supplies each step's events is `NextStreaming()`, both on `BetaToolRunnerStreaming`.